**What Managed Agents Webhooks Do Not Report**

Claude Managed Agents can POST a notification to an HTTPS endpoint when a resource such as a session, vault, environment or memory store changes state. Knowing where coverage stops prevents designs that wait for a message that never comes.

Memory stores report their lifecycle through `memory_store.created`, `memory_store.archived` and `memory_store.deleted`. No `memory_store.updated` type exists, and the omission is deliberate. The memories inside a store, and the versions of those memories, produce no webhook events of any kind. An application that needs to notice each memory change polls the memory-versions endpoints.

Environments have a similar boundary. The environment itself emits events such as `environment.created` and `environment.updated`, but its self-hosted work items are silent on the webhook channel.

Coverage also depends on timing. Each endpoint subscribes to specific `data.type` values, and an event is sent only to the endpoints holding a subscription to that type at the instant of emission. If nobody was subscribed, the event is never delivered, and adding the subscription afterward does not backfill it. Subscriptions therefore belong in place before the first event of interest.

Finally, the events that do arrive say little. Payloads are thin on purpose: they carry the event type and resource IDs, and omit `stop_reason`, `outcome_evaluations` and credential secrets. The handler fetches the resource to learn its current state. One field needs a different route: a session object has no `stop_reason` field, so the handler lists the session's events to find it.